**You have an `estrg_` ID: what to run next**

Once your Amazon S3 bucket is registered for Enterprise Frontier Safeguards (EFS, in beta), you hold an ID such as `estrg_01SDCCSbTxrXDpWc1phhtcfK`. That ID is all that the next Admin API call needs. Anthropic inspects the bucket, its KMS key, and the roles for Sealed Safety Data during the request itself, and `status.type` on the returned object holds the bucket's status. In the Python SDK, the method is `external_storage.activate`:

```python
client = anthropic.Anthropic()

storage = client.beta.organization.external_storage.activate(
    "estrg_01SDCCSbTxrXDpWc1phhtcfK"
)

print(f"status: {storage.status.type}")
```